**I use `fallbacks: "default"`, yet a refusal came straight back with no fallback. My agent uses async tools. Related?**

It can be. Server-side fallback on the Claude Messages API has limits in a request that contains the wait tool, a running result (`status: "running"`) or a late result. With `fallbacks: "default"`, the API skips fallback models that don't support async tools. If none remains for the refusal's category, the refusal stands.

Listing models explicitly behaves differently: every model you put in `fallbacks` must support async tools, or the request returns a 400 error. Handling fallback in your own code doesn't avoid the requirement, since a model you fall back to on the client side must support async tools too.